Users of a family-history app who ask for a long biography wait well past the five seconds that the developer allowed, and then get an error with no text at all.

```python
client.with_options(timeout=5.0).messages.create(
    max_tokens=1024,
    messages=[{"role": "user", "content": "Write my grandmother's biography."}],
    model="claude-opus-5-6",
)
```

This follows from how the Anthropic Python SDK handles timeouts. When the expected latency of a non-streaming request exceeds its timeout, the client ends the connection and retries without having received a response. Timed-out requests are retried twice by default, which makes three attempts in all and explains the longer wait. The exception for a timeout is `APITimeoutError`, a subclass of `APIConnectionError`, and it is the class to catch for a "this took too long" message.

A larger `timeout` gives the biography room to finish, and the streaming Messages API is worth considering for longer-running requests.